**Q: I heard the customize skill in claude-for-legal's product-legal plugin is supposed to speak up if two of my settings conflict. True?**

Yes. The `/product-legal:customize` skill in Anthropic's claude-for-legal repository tells Claude to flag the tension whenever a change would make your product counsel profile internally inconsistent. It gives two examples. In the first, scrutiny of AI-feature marketing claims is turned on while no AI policy commitments are set in `/ai-governance-legal`. In the second, the profile promises a "fast SLA" for reviews while also saying "every launch requires GC sign-off". In either case the instruction is to point out the conflict to you.